**Reference card: which ID goes first in Claude Admin API calls (Python SDK)**

Most management methods under `client.organization` take one ID as a positional argument and the rest as keywords. The prefix of an ID tells you its kind: `user_` for a member, `invite_` for an invite and `wrkspc_` for a workspace.

| Task | Call on `client.organization` | Positional ID |
| --- | --- | --- |
| Change an organization role | `users.update("user_...", role="developer")` | user |
| Remove from the organization | `users.remove("user_...")` | user |
| Delete an invite | `invites.delete("invite_...")` | invite |
| Add to a workspace | `workspaces.members.add("wrkspc_...", user_id="user_...", workspace_role="workspace_developer")` | workspace |
| List a workspace's members | `workspaces.members.list("wrkspc_...", limit=10)` | workspace |
| Change a workspace role | `workspaces.members.update("user_...", workspace_id="wrkspc_...", workspace_role="workspace_admin")` | user |
| Remove from a workspace | `workspaces.members.remove("user_...", workspace_id="wrkspc_...")` | user |

The four workspace member methods split into two pairs. With `add` and `list`, the workspace leads. With `update` and `remove`, the user leads and the workspace moves to the `workspace_id` keyword.

Keyword names differ by level as well. An organization role is passed as `role`, and a role within a workspace is passed as `workspace_role`. Entries in a workspace member list expose `user_id` and `workspace_role`.

To find the ID for `invites.delete`, call `client.organization.invites.list()`, which covers invites that are pending, accepted or expired.

In a Claude Console organization, every call above that adds, changes or removes a member is sent with an `org:admin` access token from `ANTHROPIC_AUTH_TOKEN`, and `ANTHROPIC_API_KEY` must be unset in that shell.